**Q: I'd like to save shared-screen frames from the Zoom Video SDK, and maybe feed an encoder later. Where does my own logic plug into the Zoom plugin's sample?**

It goes in a callback that you hand to the sample's delegate class. `ShareRawDataDelegate`, from the Windows screen-share guide in the `anthropics/knowledge-work-plugins` repository, takes a `std::function<void(YUVRawDataI420*)>` in its constructor and forwards each received frame to it. `YUVRawDataI420*` is the type in which raw frames arrive. The guide's suggested uses are saving the frame to a file, applying effects or sending it to an encoder.

```cpp
auto* delegate = new ShareRawDataDelegate([](YUVRawDataI420* frame) {
    // Process share frame here
    // Example: save to file, apply effects, send to encoder
    ProcessShareFrame(frame);
});
```

`ProcessShareFrame` is the app's own function. It runs on the SDK thread and must not block.